Text went in and text came out: that was the shape of everything Hana had built with Claude for her museum's collections team. It worked for drafting labels and answering questions. Then a curator asked for help with a task inside a graphical cataloguing program, and a written reply could only tell the curator what to do on screen.

The Anthropic offering to turn to at this point is Computer Use, a collection of tools that lets Claude interact with a full desktop computer environment. Compared with text-only interactions, it dramatically expands what is possible, because Claude can work with desktop applications and navigate visual interfaces. For the cataloguing task, Hana would use Computer Use so that Claude interacts with the program rather than merely describing the steps in words.